The root-cause-capa skill in Anthropic's Claude for Manufacturing plugin fills the first three disciplines of an 8D report from the NCR, the nonconformance report. D1 (Team) takes names from it, such as who found the problem and who owns quality, as a proposed team that the owner edits. D2 (Problem description) gives the quantified what, where, when, how many and against which requirement. D3 (Interim containment) carries the NCR's containment plan by location, including what has already been done.